Of the three required parts of a user-defined Claude API tool (name, description and a JSON Schema for inputs), the description carries the explanation. Claude leans on it heavily to understand when the tool applies and how to use it, so the text should be detailed on both points:

```json
{
  "name": "search_database",
  "description": "Search the product catalog by keyword. Call this when the user asks whether an item is sold. Pass short keywords.",
  "input_schema": {
    "type": "object",
    "properties": {
      "keywords": {"type": "string", "description": "Words to match in product titles"}
    },
    "required": ["keywords"]
  }
}
```